The **Analytics** page in the Claude for Government tenant admin portal is a beta feature for reporting across a whole tenant. It shows usage and estimated spend by organization, member, product, or model, and its figures can be downloaded as CSV files. The intended users are tenant administrators who report on the organizations in their tenant. A person who manages a single organization should use a different page with the same name: the **Analytics** page in the organization admin portal.